**Briefing: the Celigo plugin for a team doing EDI work**

**What it is.** The Claude marketplace lists a Celigo plugin whose purpose is to build integrations on the Celigo platform with AI. It has 30 skills. B2B/EDI and troubleshooting are two of the areas covered; the rest are flows, syncs, connections, exports/imports, mappings, scripts, settings forms, AI agents, APIs, topics, file storage, integrations, templates, and access control.

**The EDI skill.** Celigo B2B Manager EDI integrations are built with the building-b2b skill. Five subjects are named for it: trading partner onboarding, EDI profiles, file definitions, flow patterns for X12/EDIFACT, and transaction monitoring.

**Checking a configuration.** A team member who wants a resource config examined can paste it in with the /celigo-review-config command. The resource types it reviews are flow, export, import, connection, and mapping, and it flags issues against best practices.

**Diagnosing a flow.** For a Celigo flow that is stuck, empty, partial, or failing, the plugin offers /celigo-troubleshoot. To find the root cause, it reads the runs, errors, and execution logs of that flow, and it then says what to fix. The command is described as read-only until the user asks for the fix, so the diagnosis and the repair are separate steps.